`find_standards_progression_from_standard` is a Learning Commons Knowledge Graph tool for looking up progressions from a standard, but it does not return data for social studies standards. The `k12-lesson-differentiation` skill in Anthropic's k12-teacher-skills repository therefore tells Claude not to call it when adapting a Social Studies lesson. Prerequisite standards and forward standards are instead to be sourced from knowledge of the state standards' vertical alignment. The example the skill gives is adjacent-grade standards in the same strand.